Finding the bad entry in a long domain list for `web_search` or `web_fetch` requires no guesswork in Claude Managed Agents, because the 400 error message points to it. The message gives the list name followed by the entry's position, counted from zero. A developer reading the index should therefore treat 0 as the first item and 1 as the second. When the first item of `allowed_domains` is an IP address, the message begins `allowed_domains.0: IP addresses are not supported...`.